# Prompt review: a token-heavy bug report in Claude Code

A teammate who uses Claude Code with an API key asked for comments on this prompt.

```
Login is failing. Here is auth.ts:
[the whole file, pasted]
Here is the log:
[900 lines, pasted]
Here is the lockfile:
[the whole lockfile, pasted]
```

**Comment 1, the source file.** Pasted content sits in context in full for the remainder of the session. Give the path instead, and Claude can open the file and read the part in question.

**Comment 2, the log.** Cut logs and stack traces down to the 20 or 30 lines that relate to the failure before pasting them.

**Comment 3, the lockfile.** Large material such as lockfiles, build logs and data dumps belongs on disk. Refer to it by path.

**Comment 4, on the first revision.** The teammate replaced the pasted file with `@src/auth.ts`. That prefix pulls in the entire file plus its tree of `CLAUDE.md` project notes, which works against the aim of saving tokens. Drop the @ and use the bare path.

Suggested version:

```
Login is failing. Look at the validateToken function in src/auth.ts.
The full log is in logs/login.log. The relevant lines are:
[25 lines around the error]
```

**Comment 5, checking spend.** An API key sign-in is billed per token and has no usage cap, so Claude Code will not halt when costs climb. `/cost` reports this session's tokens and dollars, and the Console or cloud-provider dashboard is the other place to look.